When a Claude Desktop deployment on Bedrock has to be given the path of the AWS CLI (command line interface), the path is supplied as a string in managed configuration. JSON configurations nest it in `awsEnv` under `inference`, not in the `credential` object:

```json
{
  "inference": {
    "awsEnv": {
      "awsCliPath": "<string>"
    }
  }
}
```

The equivalent MDM key for a plist or the registry is `inferenceBedrockAwsCliPath`. Claude Desktop added it on 2026-06-16 with release v1.13576.0.